**Q: Reducing Claude hallucinations: is there one fix, or a checklist?**

It's a short checklist of three approaches, and you can use them together. A hallucination here means output that states something false or unsupported as if it were fact.

1. **Allow uncertainty.** Give Claude room to say that it isn't sure.
2. **Ground responses in direct quotes.** Have the answer rest on exact passages from the material you provided.
3. **Verify claims with citations.** Check each claim in the output against a citation that supports it.

These techniques aim to minimize hallucinations in Claude's outputs. Anthropic's guide "Reduce hallucinations" covers all three at https://platform.claude.com/docs/en/test-and-evaluate/strengthen-guardrails/reduce-hallucinations.